Three departments of a city transit agency share one Kubernetes cluster, and a crypto-mining container that nobody deployed has just appeared in it. The fares developer plans to clean up only his own team's link to Claude and leave the other two alone.

Each of those links is an MCP tunnel in Claude Enterprise, and the scope is wider than his plan. When an intruder is suspected in a cluster or host that runs the tunnel stack, the compromise response applies to each tunnel that has an install there. If the fares, maintenance and scheduling tunnels all have installs in this cluster, the agency responds for all three. Suspicion is enough to begin. A suspected intruder in the account or session of an Owner is a trigger for the compromise response as well.